Memory stores and token counts both show up in the example reply to canceling a Claude API dream, a job that reorganizes a memory store (Dreams API, research preview). A store is written as an entry like `{"memory_store_id": "...", "type": "memory_store"}`, found in `inputs` and `outputs`. The counts `input_tokens`, `output_tokens`, `cache_creation_input_tokens` and `cache_read_input_tokens` sit under `usage`, and the value `{"type": "create_new"}` belongs to `output_behavior`. All of these are parts of the `BetaDream` object.